Short text attachments sail through the upload checker at a land surveying firm, but bulky field reports fail now and then, even though the scan itself is quick. The checker runs on a host with a thin network link.

The checker receives file frames from Inference hooks (Claude Enterprise only), which are the requests Anthropic sends to an organization's AI security server so that it can allow or deny an upload. These frames do not use the timeout for prompts and tool calls. They have a separate setting, **File verdict timeout (ms)**, which accepts 1 to 10,000ms and starts at 10,000ms. The time spent transmitting the frame counts against it, so a large frame crossing a slow link can run out of time. Since the default is already the maximum, a firm still on the default cannot add time and has to shorten the transfer or the scan.